After a test run over 100 questions, a backend developer finds only 96 scores in his results. The averages look healthy, yet the log shows that the search crashed a few times.

This is how `evaluate_retrieval` behaves in the Claude Cookbook guide "Retrieval augmented generation". When the retrieval function raises an exception for a question, the Python code logs the error and moves on:

```python
except Exception as e:
    logging.error(f"Error in retrieval function: {e}")
    continue
```

A skipped question adds nothing to the score lists, so it does not count in the averages, not even as a zero. The function returns seven values:

```python
return avg_precision, avg_recall, avg_mrr, f1, precisions, recalls, mrrs
```

The first four are summary figures: average precision, average recall, average Mean Reciprocal Rank and F1. The last three are per-query lists. Comparing `len(precisions)` with the number of evaluation items shows him how many questions were dropped.